# Reading the HTTP request that creates a `wag` credential

One POST adds a workload authorization grant (WAG) credential to a vault in Claude Managed Agents. WAG, a by-request beta on the Claude API, lets an agent call an MCP server under its own identity.

```bash
curl --fail-with-body -sS \
  https://api.anthropic.com/v1/vaults/vlt_011CZkZDLs7fYzm1hXNPeRjv/credentials \
  -H "Authorization: Bearer $(ant auth print-credentials --access-token)" \
  -H "anthropic-version: 2026-10-21" \
  -H "anthropic-beta: managed-agents-2026-04-01" \
  -H "content-type: application/json" \
  -d '{
    "display_name": "Tickets",
    "auth": {
      "type": "wag",
      "mcp_server_url": "https://mcp.example.com/mcp",
      "scope": "tickets:read"
    }
  }'
```

**The path** has the form `/v1/vaults/{vault_id}/credentials`. Substitute your own vault's ID.

**The `Authorization` header** here holds a token from CLI sign-in, but any supported credential works in it. The supported ones are CLI sign-in, Workload Identity Federation, and a Developer API key, while Admin API keys are not supported. The caller needs permission to create vaults and credentials in the workspace where the agents run, which comes from the `developer` organization role in the Default Workspace and from the Workspace Developer role elsewhere.

**`mcp_server_url`** is the server's `https` URL, as declared on the agent.

**`scope`** is optional and lists OAuth scopes separated by spaces. It is a request, because the authorization server determines what it grants. Without the field, that server either applies its default scope or refuses the request.

**`aud_tenant`**, absent from this example, is the other optional field. The MCP server's documentation says which optional fields to set.

None of these `auth` fields can be edited later. They are immutable, and a different URL, scope, or tenant requires replacing the credential.